A Claude Team plan member without an owner role, or a Console organization member who is not an Admin, has no direct path to Anthropic's human support specialists. Escalating an unresolved problem means asking the account's Primary Owner, Owner or Console Admin to contact support for them. The support these members can use themselves is a chat with the AI support agent named Fin.